Even a trusted organization counts as another organization for one sandbox request, which returns 403 once the staged rollout beginning December 14, 2026 reaches the sandbox. The request is the one that triggers a Claude Code routine, where the routine's token plays the part of the API key. If that token doesn't come from the session's organization, the call fails from a `limited` cloud sandbox in the Claude Managed Agents beta.